The `"drop_block"` value of `thinking.block_binding.prefix_mismatch_behavior` (beta, header `thinking-binding-controls-2026-08-01`) makes the Messages API discard invalid thinking blocks, and that can increase output tokens on Claude Fable 5.2. Anthropic tested the extreme, with earlier thinking dropped at every turn, and the model redid its thinking and generated more output. Treat that result as the worst case. How much usage actually rises depends on the frequency with which your harness edits earlier turns.